**Locating the files that actually run**

A plugin maintainer edits files, bumps the version, and then can't tell which folder Claude Code is reading or why two version numbers disagree. She runs:

```bash
claude plugin list --json
```

For most plugins, `installPath` is the directory the plugin loads from. Built-in plugins don't have the field. The exception that concerns her is a plugin that sessions load in place from its marketplace's folder; for that kind, `installPath` is not the load location. She should read `readFromFolder`, which gives the plugin's source directory inside the marketplace folder, and `folderVersion`, the version Claude Code loaded from there. `folderVersion` can differ from `version`, which explains the mismatch, and it is absent when the plugin didn't load or declares no version.

Both `readFromFolder` and `folderVersion` need Claude Code v2.1.289 or later.